An algebraist finds the same lemma listed twice in her run's record of claims, first as OPEN and later as PROVED, and wonders whether that is a mistake. It is how the math-proof plugin's siege skill works. The claims ledger is never rewritten, so a change of status shows up as an additional line.

The plan brief gives the judge, the sub-agent that plans each round, three occasions for appending. Every load-bearing claim that the round settled or opened gets a line. Any claim whose status changed gets a new line, and the newest line for a claim supersedes older ones. Anything now known wrong gets a RETRACT line, which names the number of the entry and removes it from force. For her lemma, the later PROVED line is the current status, unless a RETRACT line further down names it.